**List Workspaces, `include_default=true` and Get Workspace**

The List Workspaces endpoint leaves out a Claude Console organization's default workspace unless the request passes `include_default=true`. Get Workspace identifies it by ID: for the default workspace, the response contains `"name": "Default"`. Both matter when reading the beta Usage and Cost Analytics API, whose rows show the default workspace under its own `wrkspc_` ID in `workspace_id`.